**Troubleshooting: a new feature is missing from Claude for iOS**

*Symptom.* You expect a recent feature in Claude for iOS, the Claude mobile app for iOS, but it does not appear.

*Possible cause.* The app on your device may not be the newest version. In that case it may need to be updated manually, which happens in the App Store.

*First check.* Work out which app you have. Claude for Intune is the managed version of Claude for iOS for Enterprise plans. When your organization installed Claude for Intune through Intune, your IT team controls when it updates, and questions about update timing belong with them.

*Fix when you update the app yourself.* Open the App Store and look at the top of the screen. Tap the "My Account" button, or your photo if that is what is shown. The pending updates sit further down that page, so scroll down to reach them. Next to Claude for iOS, tap "Update", and the app moves to the newest version.

*Common stumbling point.* After tapping "My Account" or your photo, don't stop at the top of the screen. Scrolling down is a separate step, and it is what brings the pending updates, and the "Update" button for Claude for iOS, into view.